**Decision guide: which Tasklet capability fits the job**

Tasklet, a productivity software startup in North America, builds on the Claude Platform. Its users state a goal and an agent reasons out the steps, with no workflow branches to define. Each agent is a long-lived Claude conversation. The cases below match needs to the capabilities described in Anthropic's case study, written when the product ran on Claude Sonnet 4.6 and Claude Opus 4.6.

- **The service is already supported.** Use one of the 3,000+ pre-built integrations, or connect through MCP (Model Context Protocol).
- **The service has an HTTP API but no integration.** Claude can read the API documentation on the fly and construct a working connector.
- **The service has no API.** Computer use takes over: Claude starts a browser in a cloud VM and works through the web interface.
- **The work should start by itself.** Set a trigger on a schedule or on an event such as a new email, a webhook or a calendar entry. Since everything runs in the cloud, the agent works 24x7 whether or not the laptop is open.
- **The result should be an interface.** Instant Apps lets an agent generate a live, interactive web application connected to the user's real data, for example a marketing dashboard built in minutes. It relies on Claude's code generation to produce functional UI, not static output. CEO Andrew Lee said this wasn't possible with earlier models, and he named Instant Apps and computer use as the areas where Claude's latest models pulled furthest ahead.

Customers had applied Tasklet to intelligent email triage, revenue reconciliation across tools like Stripe and Ramp, multi-source research, deal desk pipelines and competitor monitoring. One built an entire multi-agent back-office system for a venture capital firm in under a week. Users reported working automations in minutes.